Personalized content creation counted among the most impactful AI agent tasks for 32% of startups and SMBs (small and medium-sized businesses) but for just 23% of enterprises, and for 25% of respondents overall. It trailed competitor and market monitoring (30%), complex customer query resolution (35%) and managing and summarizing internal knowledge bases (41%). All four ranked below data analysis and process automation in the 2026 State of AI Agents Report.